A sales operations analyst who scripts in JavaScript has a list of Zoom meeting numbers and wants each meeting's title before his live tracker starts following it.

In the Zoom plugin for Claude (anthropics/knowledge-work-plugins), the guide "Retrieve Meeting Details and Subscribe to Events" shows the call in its WebSocket example. It sends a GET request to `https://api.zoom.us/v2/meetings/{meetingId}` with the header `Authorization: Bearer` followed by the access token. The token comes from the example's `getAccessToken()` function, which requests a Server-to-Server OAuth token from `https://zoom.us/oauth/token`.

```javascript
async function getMeetingDetails(meetingId) {
  const token = await getAccessToken();

  const response = await axios.get(
    `https://api.zoom.us/v2/meetings/${meetingId}`,
    { headers: { 'Authorization': `Bearer ${token}` } }
  );

  return response.data;
}
```

The returned object holds the fields that the example later reads, `meeting.id` and `meeting.topic`. The ID is what the tracker uses to recognize incoming events for that meeting.